Tomás runs a small moving company on Gusto and worries that some unfinished setup item will stop payroll at the last minute. He would rather hear about it at the start, in words he understands.

With Gusto connected, the payroll-prep skill in Anthropic's small-business plugin tells Claude to ask Gusto what stands in the way before building anything. The call is `list_payroll_blockers`, Gusto's payroll-blockers check. When blockers come back, Claude is to translate each one into plain English covering three things: what it means, who fixes it and where.

A blocker does not end the work. The skill treats blockers as a routing signal rather than a failure, so the run still gets built and validated. What changes is the deliverable: Tomás receives a run sheet, the person-by-person layout of hours and pay, with the blocker list attached.